**Main instructions in SKILL.md: format and hierarchy**

The main instructions of a Claude skill, the part of SKILL.md that tells Claude how to execute the task, should be structured, scannable and actionable, according to Anthropic's guide to creating Skills. The guide recommends markdown headers, bullet points for options and code blocks for examples. It also gives a hierarchy to follow: overview, prerequisites, execution steps, examples, error handling and limitations.